**Questions and answers about Tango for federal procurement data**

**Which Claude marketplace plugin searches US government contracting data?**
Tango does. It appears among the plugins in the Claude marketplace, and searching for US government contracting data is the job that its listing assigns to it.

**How many tools does the Tango server have, and what are they called?**
There are four. Their exact names are `resolve`, `search`, `search_opportunities` and `get_details`. All of them are written in lowercase, and the two names made of more than one word use an underscore between the words.

**Are `search` and `search_opportunities` the same tool?**
No. The Tango listing shows them as two separate entries in its list of four tools, alongside `resolve` and `get_details`.

**What kind of information does Tango make available?**
According to its marketplace listing, the Tango server supplies competitive intelligence on federal procurement, which is the buying that the US federal government does through contracts. The listing calls this intelligence reliable and "LLM-friendly," where LLM is short for large language model.

**Who uses the Tango server, and who gains from it?**
By the listing's account, AI agents are the ones given access to the procurement intelligence. The intended beneficiaries are procurement professionals: the listing says that the access exists so that they "can focus on delivering on mission."

**Does Tango's description cover contracting outside the United States?**
Its listing speaks only of US government contracting data and federal procurement, and it mentions no other country.